The anthropics/knowledge-work-plugins repository on GitHub hosts only Anthropic's own plugins. A notice at the top of its README warns that the file `.claude-plugin/marketplace.json` is not the list of all Claude plugins. The notice sends people looking for plugins to claude.ai/plugins and people publishing one to claude.ai/directory/manage. It adds that pull requests to the repository are not actively maintained.